A bike-share operator's maintenance assistant has halted while it waits for the operator's backend to report which docks are jammed. The developer needs to know which replies move things along and which count as asking for something new.

Claude Managed Agents has a name for the first kind: settle events. They resolve work already in progress rather than starting new work, and there are four of them:

```
user.tool_confirmation
user.tool_result
user.custom_tool_result
user.interrupt
```

If the dock lookup is a custom tool, the answer goes back as `user.custom_tool_result`. A `user.message` is not on the list. The distinction matters because a session waiting on the client (`stop_reason: requires_action`) or paused at its budget (`budget_reached`) accepts only settle events. With async tools, a session waiting on the client usually accepts a `user.message` as well.